**Q: My key sits in a file and I'd like to feed it to `ant` through a pipe. Supported? Anything I give up?**

It's supported. The Claude API's `ant` CLI reads an API key from standard input with `--api-key-stdin`, and a bearer token with `--auth-token-stdin`.

What you give up is standard input for anything else. Each flag reads all of it, so you can't also pass a JSON or YAML request body that way. Put the body in flags:

```bash
cat key.txt | ant beta:agents create --api-key-stdin \
  --name "Research Agent" \
  --model '{id: claude-opus-5-6}'
```

Here the pipe carries only the key, while `--name` and `--model` describe the agent, a beta resource. Swap in `--auth-token-stdin` if the file holds a bearer token.